At a wealth firm, an investment analyst has two jobs this week: research the companies and funds in one client's portfolio, and judge whether some portfolios should be rebalanced. Claude for Financial Advisors from Anthropic offers a connector, meaning a link from Claude to a provider, for each. FactSet's connector brings multi-asset class content to Claude, including funds and ETFs, news, company fundamentals, analyst estimates and market data, so advisors can research the companies and securities in a client's portfolio. MSCI's connector brings MSCI's proprietary data and analytics into Claude, so wealth firms can assess investment options across public and private markets, monitor performance and evaluate rebalancing opportunities. The analyst's research on holdings fits FactSet, and the rebalancing question fits MSCI.